A week of practice verdicts looks correct at a board game publisher, and the developer is ready to make upload blocking real and prove that it works. For the beta file checks in Inference hooks, the Claude Enterprise feature that holds traffic for a verdict from the organization's AI security server, the trial ends in a few steps.

If the trial used shadow mode, where a deny blocks nothing, **Mode** goes back to the value noted beforehand. If it stayed in the normal **Mode** with the server answering `allow`, the server starts returning its real verdicts. After about a minute, the developer opens a chat on claude.ai, uploads one file the rules deny, sees it refused, and finds the deny in the server's records.

The test file shouldn't be plain text or code, because such a file might get no file check.